An infrastructure engineer maintains a Claude Code plugin that ships a hook and an MCP server alongside its skills. She runs `claude plugin details formatter` in her shell to budget its token cost and finds neither of those two in the cost table. The inventory shows only notes:

```text
  Hooks (1)  PostToolUse  (harness-only — no model context cost)
  MCP servers (1)  formatter-tools  (tool schemas resolved at runtime; not counted)
```

This is expected: `claude plugin details` gives hooks and MCP servers no cost estimate and no per-component row. The two reasons differ. Hooks are harness-only and carry no model context cost. MCP tool schemas are resolved at runtime, so the command leaves them uncounted.

To see what the MCP tools add, she starts a Claude Code session with the plugin enabled, runs `/context`, and reads the `MCP tools` category.